**How to schedule an AI use policy for a nonprofit on a Claude Team plan**

This plan follows Claude Academy's tutorial on data handling and AI use policy for nonprofits. It suits an organization that is just starting with Claude or is partway through a rollout.

1. **Put the policy first.** Before training sessions or lists of use cases, write down how staff should use AI safely at work and where the guardrails are.

2. **Reserve the time.** On Team, the work takes about 30 minutes of the admin's time. Allow a few calendar days as well, because staff need that long to answer three questions that you send them.

3. **Assign tasks by role.** An Owner changes the organization settings that the tutorial configures. An Admin can invite and remove people but can't change those settings, so invitations suit an Admin and settings need an Owner. Staff in the User role use Claude and see only their own chats plus whatever colleagues share with them.

4. **Get the signature.** Whoever leads the organization signs the policy at the end, so tell that person early that it's coming.

5. **Bring staff onto the account.** Invite every staff member and explain what the policy allows and what it doesn't. For sign-in, the Team plan has single sign-on (SSO), domain verification and just-in-time (JIT) provisioning, in which an account is created at a person's first sign-in. Enterprise has the same three features.

The tutorial isn't product training or a settings walk-through. For those, use Claude Academy and the Claude Enterprise Administrator Guide.